**Telling Claude that a shell command failed**

Claude does not run bash tool commands itself, so it learns about a failure only from what the application returns. Two situations call for a failure report: a command that did not succeed and a bash session that broke. Both are handled the same way on the Claude API. The text describing what happened becomes the content of the `tool_result` block, and a flag on that block labels the call as failed. That flag is `is_error`, and its value is `true`.